**One org-level switch for Access Transparency on Claude Platform on AWS?**

*I'm scoping the work for five EFS workspaces and hoped it was a single step.*

Scope it per workspace. With Enterprise Frontier Safeguards (EFS, in beta) on Claude Platform on AWS, Access Transparency turns on for one workspace at a time. Having it on in the first of your five workspaces tells you nothing about the other four, so check each one separately.

Access Transparency records access to your data by Anthropic personnel, for everything that the feature covers. Allow some time when you verify it. Recording starts within 2 hours after it turns on, and an event reaches your Activity Feed within 2 business days of the access it records.